# Troubleshooting: Claude Desktop on third-party (3P) loses data on a Windows virtual desktop

**Symptoms**

Users sign in to a Windows virtual desktop that resets at sign-out and find chats, tasks, memory, designs, or slide decks missing. In Claude Desktop 20.3155.0 or later, the app may also ask again what kind of work they do, and Claude may begin the guided setup again as a new task.

**Cause 1: only roaming profiles are in use.** By default, roaming profiles leave out `%LOCALAPPDATA%`, so they are not sufficient alone. Keep each user's whole Windows profile between sign-ins, `%LOCALAPPDATA%` included. A profile container is one way to do that.

**Cause 2: FSLogix misses the package folder.** An FSLogix profile container keeps `%LOCALAPPDATA%\Claude-3p\`, but it does not keep the package's `LocalCache` folder. If a user's data is in a `Packages` folder, FSLogix alone does not preserve it. Check where the affected user's data is stored before treating the container as complete.

**Why some users never see the repeated question**

A missing prompt does not show that data survived the reset. The app skips the question in two cases:

- Windows signed the user in with a temporary profile.
- The user's profile folder was created by Windows less than a day ago, and one of these is also true: the desktop is a remote session, it runs multi-session Windows, or it has a profile tool such as Citrix Profile Management.

To confirm a fix, create a chat, sign out so that the desktop resets, sign in again, and check that the chat is still present.